Users of a data-cleanup web app stare at a spinner while the agent works through their files, and some of them reload the page, assuming it has frozen. The developer wants to show progress as it happens.

Claude Managed Agents (beta) streams events, the messages exchanged between an application and the agent, so the application receives real-time updates during the work. With the Python SDK, she opens the stream for her session (a running agent instance) first and sends the user message afterward:

```python
with client.beta.sessions.events.stream(session.id) as stream:
    client.beta.sessions.events.send(
        session.id,
        events=[
            {
                "type": "user.message",
                "content": [{"type": "text", "text": "Write a script that removes duplicate rows from a CSV file"}],
            },
        ],
    )
    for event in stream:
        match event.type:
            case "agent.message":
                for block in event.content:
                    if block.type == "text":
                        print(block.text, end="")
            case "agent.tool_use":
                print(f"\n[Using tool: {event.name}]")
            case "session.status_idle":
                break
```

Here `client` is an `Anthropic()` instance. Her interface can display `agent.message` text and name each tool as it is used.